At a design agency, Kwame handles the accounts. Developers there use Claude Code for several clients through the agency's Claude apps gateway, and he asks the lead engineer whether a session can say which group it should be billed to.

It can, with a setting introduced in Claude Code 2.1.327. The `attributionProject` setting names a session's billing group. The support is for Claude apps gateways that set `admin.billing_group_tag`, so there are two parts to check. The engineer first confirms with the gateway's admin that `admin.billing_group_tag` is set on the gateway. Developers then use `attributionProject` in Claude Code to name the billing group for their sessions.